**Signed a member out via the API and she was back in a minute. Bug?**

*I used the call below as a suspension in our Claude Enterprise organization. We use SSO, so maybe it silently failed?*

```
POST /v1/organizations/users/{user_id}/sign_out
```

That behavior is expected. This Admin API operation, which is in beta, ends the member's sign-in sessions, trusted devices, and OAuth tokens for your organization. It doesn't block a new sign-in, so she could return right away. Single sign-on isn't the cause: signing a member out everywhere works whichever single sign-on mode you use.

For a real block, first sign her out of your identity provider, then sign her out of Claude, and then remove her from the organization or, if you require single sign-on, disable her identity provider account.